An operations director wants to block out time for setting up the Claude for Manufacturing plugin and asks what the session will cover, in order. The plugin's `onboarding` skill runs 12 steps:

- Step 1: a systems interview and a test of the four supported connectors.
- Step 2: a bulk drop of plant documents.
- Step 3: the export folder and dropped files, each confirmed one at a time.
- Step 4: a time interview, with a shared event cross-checked for clock skew.
- Steps 5–9: vocabulary, sites, capability and machining data, standards and templates.
- Step 10: commercial rates, internal-use only, shown once for a yes.
- Step 11: the profile is shown and written on approval, the config page is rendered, and the gaps list follows.
- Step 12: connector options for every named system outside the four supported ones.